A student has cloned a demo for running agents on his own machine and wants to know how much he must set up by hand, and what happens if he changes the agent later.

In the four Claude Managed Agents poller demos (`docker/`, `docker-memory/`, `archil/`, `openshell/`) in `managed-agents/self-hosted-sandboxes` of Anthropic's `claude-quickstarts` repository, resources are files. The agent is under `agents/`, the environment under `environments/`, and in `docker-memory/` the memory store is under `memory_stores/`. One command creates them:

```
ant apply .
```

It records their IDs in `claude-lock.json`, which the scripts read. After he edits a file, running the command again updates the same resources. The one manual step is the environment key, the credential the host polls with: he mints it in the Console for the environment that `ant apply` created.